**Q: Autocomplete shows me both `ThinkingConfigEnabled` and `ThinkingConfigAdaptive` in Anthropic's Java SDK. "Enabled" sounds like the normal one. Which do I want?**

On recent models you want `ThinkingConfigAdaptive`, despite what the names suggest. Use it for Fable / Mythos 5/5.1/5.2, Opus 4.6+ and Sonnet 4.6+. Adaptive thinking is the recommended mode for Claude 4.6+ models, and in it Claude decides dynamically whether a prompt calls for thinking and how much.

```java
import com.anthropic.models.messages.ThinkingConfigAdaptive;

.thinking(ThinkingConfigAdaptive.builder().build())
```

`ThinkingConfigEnabled` is the fixed-budget mode, in which you name a token count with `budgetTokens(N)`. It is the right choice for models older than 4.6. Opus 4.6 and Sonnet 4.6 treat it as deprecated, while Fable / Mythos 5/5.1/5.2, Opus 4.7+ and Sonnet 5+ reject it with a 400.